# Review comments on a draft Claude Code onboarding guide

> "Your personal `~/.claude/CLAUDE.md` is replaced by the project's file."

Incorrect. CLAUDE.md files, which hold persistent instructions for Claude, are concatenated into context rather than overriding each other. The order runs from broadest scope to most specific, so both files are present.

> "CLAUDE.md must sit at the repository root."

Project scope has two valid locations, `./CLAUDE.md` and `./.claude/CLAUDE.md`. Please also list user scope (`~/.claude/CLAUDE.md`) and managed policy for an organization.

> "Project hooks go in `~/.claude/`."

That path holds user-level defaults. Project-scoped settings, hooks, skills, subagents, and rules are read from the `.claude/` directory at the project's root.

> "Claude Code ignores AGENTS.md."

Claude Code can load a project's AGENTS.md files in place of CLAUDE.md. With v2.1.277 or later, a repository that has AGENTS.md and no CLAUDE.md gets it read as project instructions, and the **Project instructions** setting in `/config` can select both files or only `CLAUDE.md`. Add a warning that some sessions can't read `AGENTS.md`, and that importing it from a `CLAUDE.md` is the route there.

> "Tell Claude the team conventions in your first message and it will keep them."

This is risky in long sessions. When a conversation approaches the auto-compact window, Claude Code summarizes it automatically, which is called compaction. Instructions given only in conversation may not make it through. Project-root CLAUDE.md and auto memory (the notes Claude writes for itself) do survive, so direct readers to put conventions in the project-root CLAUDE.md.